**One request for a whole month**

To produce a monthly report on Claude chat projects, a backend engineer at a games studio loops over thirty days, makes a request for each and merges the rows himself. The Claude API's Get Chat Project Usage endpoint can do the aggregation. It serves organizations on a Claude Enterprise plan and needs an API key with the `read:analytics` scope.

Sending `starting_date` opens a date range and enables rollup mode, which returns one row per entity aggregated over the whole range. The value is a UTC date in YYYY-MM-DD format, is inclusive, and cannot be earlier than 2026-01-01. A request uses either `date` (a single day) or `starting_date`, not both, so he removes `date`. The `ending_date` shown here is exclusive.

```bash
curl -G https://api.anthropic.com/v1/organizations/analytics/apps/chat/projects \
    -H "Authorization: Bearer $ANTHROPIC_API_KEY" \
    -d 'starting_date=2026-04-01' \
    -d 'ending_date=2026-05-01'
```